`client.beta.environments.create` is the TypeScript SDK method that creates an environment for Claude Managed Agents. It takes a `name` and a `config`. In the example, `config.type` is `"cloud"`, and `networking` has type `"limited"` with `allow_package_managers` and `allow_mcp_servers` both true. The returned object has an `id` of the form `env_...`.

```typescript
const environment = await client.beta.environments.create({
  name: "my-dev-env",
  config: {
    type: "cloud",
    networking: { type: "limited", allow_package_managers: true, allow_mcp_servers: true },
  },
});
console.log(environment.id); // env_...
```